Getting H.264 video of the single active speaker at 720p and 25 fps from Zoom RTMS takes four values, shown below. Each can be changed: JPG is codec 5 and PNG is 6; SD, FHD 1080p and QHD 2K are resolutions 1, 3 and 4; any rate from 1 to 30 fps is allowed, with 25 typical; and speaker view (4), gallery view (5) or single individual stream are the other data options. The media-types reference in the partner-built Zoom plugin for Claude calls this example object `videoParams`.

```javascript
const videoParams = {
  codec: 7,
  resolution: 2,
  fps: 25,
  data_opt: 3
};
```